**Picking a Claude model for fast, simple classification**

Labeling text as positive or negative is both simple and often speed-critical, and that combination is the only one for which Claude Haiku (`claude-haiku-5-5`) should be chosen. A million input tokens cost $0.10 on this model and a million output tokens cost $0.50, against $4.00 and $20.00 on `claude-opus-5-6`. Example settings for such a Claude API request in the Python SDK are:

```python
client.messages.create(
    model="claude-haiku-5-5",
    output_config={"effort": "low"},
    max_tokens=1024,
    messages=[{"role": "user", "content": "Positive or negative: I loved it"}],
)
```